**Renewal briefing: where legacy Claude Enterprise seats are heading**

Both legacy Claude Enterprise plan types end up on the single Enterprise seat, a usage-based model in which the seat fee covers access and consumption is billed separately. The trigger in each case is the next contract renewal.

To see which path applies, an administrator checks the seat names in Organization settings > Organization and access. Chat and Chat + Claude Code seats mark the legacy usage-based arrangement. "Standard" and "Premium" seats mark the older seat-based plan.

**Path one: Chat and Chat + Claude Code.** The transition is automatic at renewal. All users land on the Enterprise seat no matter which of the two types they hold now, so the organization goes from two seat types to one. Usage on these plans is already charged separately from seat fees. Questions about an upcoming renewal go to the organization's Anthropic Contact or the Anthropic Sales team.

**Path two: Standard and Premium.** These seats exist only where an organization was provisioned with them before the transition to usage-based billing, and new Enterprise contracts do not offer them. At renewal the plan changes billing model, from seat-based to usage-based on the single Enterprise seat. An organization that prefers not to wait can ask its Anthropic Contact or the Sales team about migrating ahead of renewal. It should review its spend limits in Organization settings > Usage first, because after the move they count all usage and a low limit can quickly block users.

An organization that recently signed a new Enterprise contract follows neither path, since it already uses the single Enterprise seat.